A clinical operations lead has a study folder holding every report written after visits to trial sites, and all of them must be reviewed before the week ends. Opening them one by one looks impossible.

Anthropic's Claude Science product guide recommends Claude Cowork, the desktop application where Claude works across local files and connected systems, for study- and submission-level work that spans folders and apps. Reviewing every site monitoring report in a study folder is one of its examples. The guide gives three more: reconciling a section of a TMF (trial master file), drafting a CSR (clinical study report) section from a folder of TLFs (tables, listings and figures), and checking serious adverse event write-ups with the request "Review the SAE narratives in this folder against the protocol and flag any that meet expedited reporting criteria."